**Q: Exact wording to get a themes brief from call transcripts in Cowork?**

Put the transcripts in one folder, point Claude Cowork at it, and use this suggested prompt:

```
Read every transcript in this folder and cluster what customers are saying into themes. For each theme give me the count, the best one-line quote, and which accounts said it. Write the one-page themes brief to the folder for product and marketing.
```

Each part has a job. The count, quote and accounts supply evidence for every theme, naming product and marketing sets the audience, and the one-page limit makes Cowork rank themes by frequency. The finished brief lands in the folder with the transcripts.